An online furniture store receives a steady stream of customer emails, and each one has to land in the right queue: returns, delivery or billing. The developer has been maintaining a list of keywords, and it misfiles any message phrased in an unexpected way. She wants a language model to do the sorting without making customers wait.

Claude Haiku 5.5 on Claude Platform is built for this kind of job. Its intended uses are high-volume, latency-sensitive work: classification, routing, extraction and subagent tasks. Choosing a queue for an email is classification and routing, and pulling an order number out of the message is extraction.

To use it on the Claude API, she sets the model ID in her requests to `claude-haiku-5-5`. The model was released on October 7, 2026.